Setting up Claude Models on Google Cloud (Anthropic managed), the Anthropic-run Claude API that you reach from a Google Cloud project, produces a new Anthropic organization for that project. The new organization stands apart from any that the company already holds, Claude Enterprise organizations included. Customers with an existing discount should speak with their Anthropic or Google Cloud account representative before the first setup step, because a discount can't be applied to usage that has already occurred.